**Q: I'm after marketing copy that sells everyday usefulness first and doesn't preach about being green. Did any variation in the orchestrator-workers cookbook come out that way?**

The benefit-practical one did. The Claude Cookbook orchestrator-workers tutorial (December 19, 2024) has an orchestrator LLM assign subtasks to worker LLMs, and in its sample run the third subtask called for problem-solution copy about an eco-friendly water bottle.

That worker opened with daily annoyances: "Tired of lukewarm coffee by mid-morning...?" Short paragraphs under bold headings came next, dealing with temperature retention, durability, convenience and cost savings. The environmental advantages were woven into those points, as in the heading "Better for Your Wallet and the Planet". The orchestrator chooses subtask types at runtime, so benefit-practical was its decision for that input and is not a fixed option.